**Q: Key's created and Anthropic's service principal is in Entra. Where do I click in the Azure portal to connect them for Claude CMEK?**

You add a role assignment on the customer-managed encryption key (CMEK) itself:

1. Open your key vault, select **Keys**, and open the key. Use the key's access control, not the vault's.
2. On the key's **Access control (IAM)** tab, click **Add > Add role assignment**.
3. On **Role**, select **Key Vault Crypto Service Encryption User** and click **Next**.
4. On **Members**, click **Select members**, search for `anthropic-cmek-client-us`, select it, then click **Select** and **Next**.
5. On **Review + assign**, click **Review + assign**.

Anthropic's application can then read the key's metadata and use the key to wrap and unwrap other keys.